Is a particular Claude tier required before an application can answer in Chinese or Hindi? No. A developer can pick Claude Fable 5.2, Claude Opus 5.6, Claude Sonnet 5.6, Claude Haiku 5.5 or any other Claude model and still get input and output handling for languages beyond English. Strength differs from language to language and is particularly high in widely spoken ones, but access to the capability does not depend on the model chosen. Claude Platform calls this capability multilingual support and offers it on all models.